Consider a customer with more than one account on your service whose agents run in Claude Managed Agents. You assign each account an identifier, `acme-prod` for instance. From then on, a workload authorization grant (beta, by request) that names no account is refused, and so is one naming an account that doesn't belong to the customer in `iss`. A grant that passes gets a token for the account it names. The customer sets your identifier as `aud_tenant`.